An extraction pipeline that forces a tool call to obtain schema-shaped data breaks with a 400 on Claude Sonnet 5.5 and 5.6, Claude Opus 5.5 and 5.6, Claude Fable 5.1 and 5.2, and Claude Mythos 5.1 and 5.2, because the Claude API rejects `tool_choice` types `any` and `tool` there. The pipeline can move to structured outputs. If it keeps the tool, the prompt should mention that tool by name, `strict: true` keeps its arguments schema-valid, and the choice becomes `tool_choice: {type: "auto"}`.